The evaluation guide of the mcp-builder skill, in Anthropic's anthropics/skills repository, describes a five-step process for creating an evaluation of an MCP server. Step 1 is Documentation Inspection, step 2 is Tool Inspection, step 3 is Developing Understanding, step 4 is Read-Only Content Inspection and step 5 is Task Generation. The last step comes after the content has been inspected and produces 10 human-readable questions, which an LLM should be able to answer with the MCP server and which follow the guide's question and answer guidelines.